**`CredentialUpdateParams` carries the vault ID (Java SDK, beta)**

`CredentialUpdateParams` is the request object for rotating a credential in a Claude Managed Agents vault, which stores MCP server credentials. A token refresh is one occasion for such a rotation. The builder holds the vault ID through `.vaultId(...)` and the new auth values through `.auth(...)`. The credential's own ID is the first argument of `update`, which differs from `create`, where the vault ID comes first. Here `newAuth` is a `BetaManagedAgentsMcpOAuthUpdateParams` object.

```java
client.beta().vaults().credentials().update(credential.id(),
    CredentialUpdateParams.builder()
        .vaultId(vault.id())
        .auth(newAuth)
        .build());
```